The label "promptable" describes an offering whose end users can send open-ended prompts and get open-ended output. It matters for Enterprise Frontier Safeguards (EFS) for customer traffic (beta), which keeps Claude safety data in a bucket that a company or its customer holds, because it affects which customers must be eligible. The test for promptable and non-promptable offerings decides whether the label applies. Only some approved companies can offer EFS for a promptable offering. A company that isn't sure asks Anthropic, through its account team or the sales team, before starting setup.